**Q: I assumed ChIP-seq would work out of the box in the nextflow-development skill, same as RNA-Seq. True?**

A: Not quite. The nextflow-development skill in Anthropic's bio-research plugin will suggest nf-core/chipseq when a study's library strategy (its type of sequencing assay) is ChIP-seq, but you have to set that pipeline up manually by following the nf-core documentation. Four pipelines are in this position:

- nf-core/chipseq is suggested for ChIP-seq.
- nf-core/methylseq is suggested for Bisulfite-Seq.
- nf-core/smrnaseq is suggested for miRNA-Seq.
- nf-core/ampliseq is suggested for Amplicon data.

RNA-Seq is treated differently, because nf-core/rnaseq is one of the fully supported pipelines, along with nf-core/atacseq and nf-core/sarek. Those three come with configs, samplesheet generation and documentation.